One send that always happens, followed by one that depends on the answer: this is how a TypeScript client of Claude Managed Agents (beta SDK namespace) treats a custom tool call that needs approval. The client first awaits its own `approvedByUser(event.name, event.input)`. Whatever the outcome, it sends a `user.tool_confirmation` with `tool_use_id: event.id` and `result: approved ? "allow" : "deny"`. Only inside `if (approved)` does it run the tool and make a separate `client.beta.sessions.events.send` call with a `user.custom_tool_result`. This sequence applies to an `agent.custom_tool_use` event whose `evaluated_permission` is `"ask"`.